**Q: Subagents spawning subagents in Claude Code. Can OTel show who launched whom? Some events have no parent field at all.**

Use `parent_agent_id`, available on events from Claude Code v2.1.310. It holds the `agent_id` (the subagent identifier) of the agent that spawned or last resumed the subagent raising the event. Matching one event's `parent_agent_id` to another's `agent_id` links a subagent to that agent.

The attribute is absent when the spawning or resuming agent is the main session, so subagent events can legitimately lack it. Because a resume counts, the value may point to the agent that last resumed the subagent rather than the one that first created it. Claude Code attaches `parent_agent_id` only to events, never to metrics.